Mixed-case IDs raise a question for a game studio on Google Cloud. Its player-support bot comes from a vendor on Claude Platform, the studio is creating its own encryption key, and the vendor supplied the user profile ID `uprof_011CZkZCu8hGbp5mYRQgUmz9`. Should the ID go on the key as written?

Not in Google Cloud KMS. For a customer-held key under Enterprise Frontier Safeguards (EFS), the studio follows Anthropic's Google Cloud KMS guide for customer-managed keys. At the point where the guide adds the organization label, the studio also adds a second label, `anthropic-efs-user-profile`, set to the user profile ID in lowercase: `uprof_011czkzcu8hgbp5myrqgumz9`. The user profile identifies the studio as the vendor's customer.

The studio then sends the vendor the key's full resource name, and the vendor registers the key with Anthropic. Azure Key Vault differs here, since its tag keeps the capitals.